**Deny globs in srt must not end in a separator**

A deny glob in Anthropic Sandbox Runtime (srt) is a wildcard pattern that blocks access to matching paths. It must not end in a path separator. The separator would become part of the compiled pattern, and the result could match no path at all. For that reason `denyRead`, `denyWrite` and a credential file with `mode: "deny"` all reject such an entry at config validation. Write the pattern as `/data/*`, or add a `**` segment to match at any depth.

```json
"denyRead": ["/data/*"]
```